**Q: I see `tool_change` events in my copy of the Anthropic PHP SDK, but not the beta for changing tools mid-conversation. Weren't they released together?**

They came in two consecutive releases. Version 0.40.0 of the Anthropic PHP SDK (2026-07-24) added tool addition and removal blocks together with `tool_change` events. The beta value `mid-conversation-tool-changes-2026-07-01` was added separately, in version 0.41.0 (2026-08-06).

What you describe matches 0.40.0, which has the blocks and events but predates the beta value. The `2026-07-01` in the beta's name is not the date of the PHP SDK release that added it. Moving to 0.41.0 or later gets you both additions.